**Not resending the whole conversation**

Elena's language-practice app keeps every chat in its own database and uploads the full history to Claude on each turn. She would like to send only the learner's newest message.

The `thread` parameter of the beta Messages API uses a Thread, which is conversation state held by the server. On the first request, `{"type": "create"}` asks the server to hold the conversation's state under the response's `id`:

```json
{"thread": {"type": "create"}}
```

On the next request, she resumes from that response and sends only the new turn's messages:

```json
{
  "thread": {"type": "continue", "previous_message_id": "<previous response id>"},
  "messages": [{"role": "user", "content": "How do I say that politely?"}]
}
```

`previous_message_id` is the `id` of the previous response in the Thread. The response shape is unchanged, so her parsing code stays as it is.